**What filters does a memory listing accept?**

*My admin page only cares about the notes area of a Claude Managed Agents memory store. Fetching the whole store and filtering in Python feels wasteful. Options?*

Two parameters on `client.beta.memory_stores.memories.list` narrow the results. `path_prefix` scopes the listing to part of the store, and `depth` bounds the tree walk.

```python
for m in client.beta.memory_stores.memories.list(store.id, path_prefix="/notes/"):
    print(m.path)
```

End the prefix with a slash. `"/notes/"` matches `/notes/a.md` but not `/notes_backup/old.md`, so a similarly named sibling stays out of your page. Results can include both memories and `memory_prefix` entries, the directory-like nodes of a hierarchical listing, and both kinds have a `path`. Memory stores are in public beta, and the SDK sets the `agent-memory-2026-07-22` header on this call.